A Mac running a macOS version earlier than 13.3 falls below the requirement for using the Claude add-in in PowerPoint on Mac. The route for people on those older systems is PowerPoint on the web in a current browser, which is a supported version. That macOS 13.3 minimum belongs to the Mac version of Claude for PowerPoint, which also calls for PowerPoint 16.46 or later.